Volunteers' bird-survey spreadsheets are cleaned by a tool-calling agent, and the developer wants a rough running total of tokens without summing anything per request. The agent already pauses each time its history is condensed.

Those pauses come from threshold compaction (Messages API, beta `compact-2026-01-12`) with `pause_after_compaction` enabled. Compaction happens when input tokens reach the trigger threshold, so the number of compactions times that threshold approximates what has been consumed. In Python:

```python
TRIGGER_THRESHOLD = 100_000
TOTAL_TOKEN_BUDGET = 3_000_000
n_compactions = 0

# after each response
if response.stop_reason == "compaction":
    n_compactions += 1
    over_budget = n_compactions * TRIGGER_THRESHOLD >= TOTAL_TOKEN_BUDGET
```

With a 100,000-token threshold and a 3,000,000-token budget, the test first passes at the thirtieth compaction. The product is an estimate and not an exact count, so it suits deciding when to wind down. `TRIGGER_THRESHOLD` is the same number sent as the trigger's `value`.